A length limit in Claude caps how long a single conversation can become, and it relates to the context window, the amount of information Claude can work with in one chat. Someone who hits a length limit has two options. They can start a new conversation, or they can use features like projects to work with larger amounts of information more efficiently.